**`tool_used` grader with `tool: Skill`**

A `tool_used` grader set to `tool: Skill` checks whether your skill produced the answer in a Claude Code plugin eval. Save it as, for example, `graders/skill-fired.md`:

```markdown
---
type: tool_used
tool: Skill
input_match: '"skill"\s*:\s*"(?:[\w-]+:)?your-skill-name"'
---
```

Replace `your-skill-name` with the skill's directory name under `skills/`, the name Claude invokes it by. The grader passes when Claude invoked that skill at least once in the run, and the namespaced `plugin-name:skill-name` form counts too.